**Auto-update for Claude Code plugins**

Auto-update is a setting that fetches new versions of Claude Code plugins in the background. It applies per marketplace, where a marketplace is the JSON catalog that lists plugins and where to fetch each one. The setting lives on the user's side, not with the plugin's author. For a plugin distributed through an author's own marketplace, automatic updates are off and users update with a command.